**Do I have to paste current Langfuse docs into Claude Code myself when I use the Langfuse plugin? And how does it reach my Langfuse data?**

Pasting docs isn't needed, because the Langfuse plugin for Claude Code automatically fetches the latest Langfuse docs. For access to data, the plugin uses the `langfuse-cli`, the Langfuse command-line tool, to interact with the user's own Langfuse instance. Querying traces and datasets is done via that CLI, as in the example request "Query my recent traces using the Langfuse CLI". Langfuse, the platform on the other end, is an open-source LLM engineering platform for tracing, prompt management and evaluation.